A dairy cooperative lets Claude Enterprise read milk-collection schedules on its private network. Its operations engineer deployed everything from plain manifests with `kubectl apply`, then found that the address had been entered wrong. A forum tip says to wipe the stored address and rerun the installer.

That tip belongs to a different kind of install. A corrected domain or ID for a Claude Enterprise MCP tunnel is deployed along one of two paths, chosen by the server certificate. An install made with `kubectl apply` always uses your own server certificate, and setup doesn't run with that option. The engineer checks the certificate against the correct domain, renews it if a check fails, and applies the change.

The other path covers a server certificate that the setup component issues. There you remove the stored domain and run setup again, even when the tunnel ID alone was wrong.